**Q: Which fonts does the pptx skill consider safe, and can headings still look distinctive?**

Seven fonts are on the safe list in the pptx skill from Anthropic's anthropics/skills repository: Arial, Calibri, Cambria, Times New Roman, Courier New, Bookman Old Style and Century Schoolbook. "Safe" means two things: the font renders true-to-width in the skill's visual QA (its LibreOffice-rendered check of the slides) and it ships with Office. Claude is told to use these for body text and anything where fit matters.

For headers with personality at zero QA risk, the skill pairs a safe serif header (Cambria, Bookman Old Style or Century Schoolbook) with a safe sans body (Calibri or Arial). The pairing gives visual contrast while overflow checks stay reliable.